**Worked Example: Two Requests to the SumUp Plugin**

Consider a developer who has two SumUp tasks, one involving a card reader and one involving a backend service. The developer works with the SumUp plugin for Claude, which is used by asking Claude to help build a SumUp integration.

*First request.* The developer writes, "Set up SumUp Cloud API to control a Solo card reader remotely". The Cloud API is one of the terminal solutions in the plugin's reference documentation. The others are the Android Reader SDK, the iOS Terminal SDK, Tap to Pay and Payment Switch.

*Second request.* Turning to the server, the developer writes, "Add SumUp payment processing to my Node.js backend". Node.js is among the SumUp server SDKs (software development kits) that the reference documentation covers. Server SDKs for Python, Go, Java, PHP, Rust and .NET are documented as well.

*What follows each request.* The plugin's marketplace listing describes three things that it does when asked for a SumUp integration. It identifies the right integration path, it takes the developer through the implementation end-to-end, and it supplies endpoint specifications with retry and error handling.

*Other starting points.* A developer with a point-of-sale (POS) app could begin with "Integrate SumUp card payments into my Android POS app". Someone who runs an online store could begin with "Add SumUp online checkout to my e-commerce site".